**Exit codes and JSON output: one per hook in Claude Code**

Exit codes and JSON output are the two signaling approaches available to a Claude Code hook, and each hook should use just one of them. The first relies on exit codes alone, where code 2 means "stop, don't do this." The second exits 0 and prints a JSON object to stdout for structured control, as in this output that ends the turn:

```json
{ "continue": false, "stopReason": "Build failed, fix errors before continuing" }
```

A script that prints JSON like this should finish with exit code 0.